`memory_20250818` is the `type` of the memory tool in the Claude Messages API (`POST /v1/messages`). Its entry in the `tools` array also has a `name`, fixed to `"memory"`. The model calls the tool by that name, and the same name shows up in the `tool_use` content blocks that represent the model's use of the tool.

```json
[{"type": "memory_20250818", "name": "memory"}]
```